To hand the `ant` CLI's login to another HTTP client such as `curl`, a developer needs the access token as text that can be placed in a Claude API request header. The CLI will print the token of whichever profile is active. The subcommand that does so is `ant auth print-credentials`, run with the `--access-token` flag:

```bash
ant auth print-credentials --access-token
```